A finance team that wants Claude spend totaled by cost center needs each claude.ai project labeled with a code, such as `cost_code` = `CC-4410`, so that usage and cost can be grouped by it. Those labels are called project tags, and the way to set them from an external system is the Admin API for project tags. Two conditions apply before building on it. The organization must be a Claude Enterprise organization that is eligible for the feature, and the feature's release status is beta.